**Payment Processor Settlements Reference (month-end-prep skill)**

The Payment Processor Settlements Reference is a file in the month-end-prep skill of Anthropic's Small Business plugin, kept in the GitHub repository anthropics/knowledge-work-plugins at `small-business/skills/month-end-prep/reference/paypal-settlements.md`. It describes the settlement data of three payment processors: PayPal, Square and Stripe. A final part, shared by all three, gives the logic for reconciling each processor's deposits against bank deposits recorded in QuickBooks.